**Q: I assumed `claude --safe-mode` disables every hook, yet my company's hooks still run. Why?**

Safe mode disables your customizations, but some managed configuration stays on when an organization manages Claude Code. These items remain active:

- The policy in managed settings
- Status line and file-suggestion commands set in managed settings
- Command, HTTP, prompt, and agent hooks set in managed settings
- Command, HTTP, prompt, and agent hooks in force-enabled plugins, in v2.1.326 or later
- Your organization's mods, in v2.1.326 or later

A company hook that runs under `claude --safe-mode` is therefore expected if it's one of those four types and comes from managed settings or, on v2.1.326 or later, from a force-enabled plugin.